**Q: How do I archive a Managed Agents session on Amazon Bedrock?**

Send a POST request to the Archive Session endpoint of the Claude API on Amazon Bedrock. The route is:

```
POST /anthropic/v1/sessions/{session_id}/archive
```

Replace `{session_id}` with the unique identifier of the Managed Agents session you want archived. The method is POST, the path starts with `/anthropic/v1/`, and it ends in `/archive`. This endpoint is part of the beta API, and the reference example sends the header `anthropic-beta: managed-agents-2026-04-01`. A successful call answers with status 200 and a `BetaManagedAgentsBedrockSession` object, which describes a Managed Agents session on Amazon Bedrock.